**Comparing the three citation checks in Scholar Sidekick**

Scholar Sidekick is an MCP plugin in the Claude marketplace for resolving, formatting, exporting and checking scholarly references. Three of its tools are checks, and each answers a different question from different data.

| Tool | What it does | What it draws on |
|---|---|---|
| `checkRetraction` | It surfaces retractions, corrections and expressions of concern. | Crossref / Retraction Watch |
| `checkOpenAccess` | It returns open-access (OA) status and the best legal landing-page or PDF URL. | Unpaywall |
| `verifyCitation` | It cross-checks the cited title against the resolved record. | The record resolved at the cited identifier |

`checkRetraction` covers more than its name suggests, because corrections and expressions of concern are reported alongside retractions. `checkOpenAccess` returns two things, a status and a link, and the link is either a landing page or a PDF. For `verifyCitation`, the purpose is to detect the AI-driven citation fabrication pattern documented by Topaz et al. (Lancet 2026), and the method is a comparison between what the citation says and what the identifier resolves to.

All three share one trait: they are single-citation checks. That sets them apart from the plugin's `resolveIdentifier`, `formatCitation` and `exportCitation` tools, which take either one identifier or a comma- or newline-separated batch. A user can therefore resolve or export a list of identifiers together, while retraction, open-access and verification questions are asked about each citation individually.